After a month of evenings, a freelance developer has finished an add-on for Claude aimed at property managers. He notices that his plugin type is missing from a list in Anthropic's GitHub repository anthropics/knowledge-work-plugins and plans to open a pull request that adds his work.

That is the wrong route. The repository hosts only Anthropic's own plugins, and its `.claude-plugin/marketplace.json` file is not the list of all Claude plugins. Pull requests to the repository are not actively maintained.

Two addresses do what he wants. To see which plugins exist, he looks at claude.ai/plugins. To publish his own, he submits it at claude.ai/directory/manage. The same distinction matters to anyone searching: a plugin's absence from that `marketplace.json` file says only that it is not among the Anthropic plugins hosted in that repository.